**Do I need to re-explain the whole backstory to Claude Tag?**

*There's a long Slack discussion about a bug. Must I summarize it all before handing it over?*

Link it instead. Claude Tag reads the thread you tag it in, can search your workspace's public channels, and works with the channel's connections, meaning the tools an admin linked, like GitHub or Drive. When the background already sits in a thread, a channel or a connected tool, point to it and state the outcome in one sentence:

```text
@Claude take over the bug in the thread linked above. Fix it and open a draft PR.
```

A short request like this suits most cases. Add more detail when a mistake would be costly to undo.